A freelance automation consultant inherits a client project in which Claude operates a desktop accounting program. The tool definition says `computer_20241022`, the client wants the 2025-01-24 version, and he wonders which fields he must rewrite.

In the Claude API's beta Messages endpoint (POST `/v1/messages`), the computer use tool definition of version `computer_20250124` requires `type: "computer_20250124"`, `name: "computer"`, `display_width_px` and `display_height_px`. It also accepts `display_number`, which is optional and may be null. These are the same field names that `computer_20241022` uses, so within the definition the required change is the `type` string:

```json
{
  "type": "computer_20250124",
  "name": "computer",
  "display_width_px": 1366,
  "display_height_px": 768,
  "display_number": null
}
```

He can also leave `display_number` out entirely. The two screen-size fields cannot be left out.